**The data types behind Multi Round-Trip Requests in MCP**

SEP-2322, "Multi Round-Trip Requests", is a Model Context Protocol (MCP) proposal created on 2026-02-03. Its status is Final, so it records the design as accepted, and the current MCP specification governs any later changes. It lets a server ask the client for something, such as user input through elicitation, while handling a request that the client started. These TypeScript schema types carry the exchange:

```typescript
export interface InputRequiredResult extends Result {
  inputRequests?: InputRequests;
  requestState?: string;
}

export interface InputResponseRequestParams extends RequestParams {
  inputResponses?: InputResponses;
  requestState?: string;
}

export type ResultType =
 | "complete"
 | "input_required"
 | string;
```

`InputRequiredResult` travels from server to client, and both of its fields are optional. `inputRequests` is a string-keyed map of requests that the server issued and that must be completed before the client can retry its original request. `requestState` is state that the client hands back on that retry.

`InputResponseRequestParams` travels from client to server and may be included in any client-initiated request. Its `inputResponses` map mirrors the server's map: each key found in `inputRequests` must reappear in `inputResponses`, paired with the response to that request.

A method such as `tools/call` can now answer with either final content or a request for input, which makes its response polymorphic. The proposal therefore adds a `resultType` field to the base `Result`, and the client should parse it to learn which kind of result it received. The value `"complete"` marks a successful request whose result holds the final content. The value `"input_required"` marks an incomplete request whose result is an `InputRequiredResult`. The trailing `string` in the union leaves room for extensions. When a result has no `resultType` at all, the client should assume `"complete"` for backwards compatibility.